**Decision guide: where does this piece of trade study information go?**

Engineers using Anthropic's claude-for-manufacturing plugin, found in the anthropics/claude-plugins-official repository on GitHub, may meet the variant manifest in two ways. The `design-space-explore` skill can emit one, or a person can fill one in by hand when no CAD backend is available. In both cases the `trade-study-report` skill consumes it, and the variant manifest contract sets what belongs inside. These questions sort each item.

**Is it a design variant, or a measured property of one?** It goes in the manifest. Variants and their measured properties are what the manifest carries.

**Is it a criterion, a weight or a score?** It stays out of the manifest. All three are part of the trade study matrix, which `trade-study-report` loads as a separate input.

**Does it say whether a larger or smaller value is preferable?** That is criterion direction, and it is loaded along with the matrix, one direction for each criterion. Some criteria, mass and cost among them, are lower-is-better, and others are higher-is-better. According to the contract, a wrong direction silently inverts the result.

**Does it concern whether an option meets a hard requirement?** That is constraint compliance. It is also loaded along with the matrix, and `trade-study-report` checks it apart from scoring.

**What happens to an option that fails a hard requirement?** It is disqualified. The contract draws a firm line between disqualifying an option and giving it a low score, and it describes mixing the two as a common error.